# Decision guide: which read scope shows which Zoom Events data

An app that only displays Zoom Events information can choose its Zoom classic OAuth scopes (named permissions) by starting from the data it wants. The mappings below come from `classic-scopes.md`, a reference file in the partner-built Zoom plugin for Claude in Anthropic's knowledge-work-plugins repository.

**If the app needs to know who signed up or who is in a session,** look at `zoom_events_registrants:read` or `zoom_events_registrants:read:admin`. Their APIs are List registrants and List session attendees. The attendee list for a session is filed here and does not appear under the session read scopes.

**If the app needs reports,** `zoom_events_reports:read` and `zoom_events_reports:read:admin` each cover six of them: event registrations, event attendance (Live or Lobby), session attendance, event survey, chat transcripts and custom.

**If the app needs the schedule and its details,** use `zoom_events_sessions:read` or `zoom_events_sessions:read:admin`. They cover List sessions and Get the session information, the listings for reservations, interpreters and polls, Get session livestream configuration, and Get ticket session join token by Event ID and Session ID.

**If the app needs exhibitors or sponsorship levels,** `zoom_events_exhibitors:read:admin` is described as "View exhibitor information for an event". It includes List sponsor tiers alongside Get an exhibitor and List exhibitors.

**If the app needs ticket categories or registration forms,** turn to `zoom_events_ticket_types:read` or `zoom_events_ticket_types:read:admin`. In addition to List ticket types, they cover List registration questions for an event and List registration questions for ticket type.